**Q: For validating Zoom webhook events, I assumed I'd just use the client secret from App Credentials. Correct?**

No, webhooks have their own value. The environment variables hub in the Zoom plugin, a partner-built Claude plugin in the anthropics/knowledge-work-plugins repository, lists `ZOOM_WEBHOOK_SECRET` / `WEBHOOK_SECRET_TOKEN` as the `.env` keys for Zoom webhooks and event validation. According to the hub, the value is found in Zoom Marketplace under Event Subscriptions -> Secret Token.

```
ZOOM_WEBHOOK_SECRET=your_secret_token
```

The client secret is a separate entry in the hub. `ZOOM_CLIENT_SECRET` comes from your app -> App Credentials and is listed for products such as OAuth and the REST API, with webhooks absent from that list.